A piano teacher who codes on the side wants a Python command-line helper that remembers what each student is practicing. A folder beside the script is all the storage he needs, and he has no wish to write a loop that shuttles tool requests back and forth.

The Claude memory tool fits, together with two pieces of the Python SDK. `BetaLocalFilesystemMemoryTool`, imported from `anthropic.tools`, stores memory in local files, and the tool runner handles the loop.

```python
import anthropic
from anthropic.tools import BetaLocalFilesystemMemoryTool

client = anthropic.Anthropic()
memory = BetaLocalFilesystemMemoryTool(base_path="./memory")

runner = client.beta.messages.tool_runner(
    model="claude-opus-5-6",
    max_tokens=1024,
    messages=[{"role": "user", "content": "Remember that Priya is learning a Chopin waltz."}],
    tools=[memory],
)

final_message = runner.until_done()
print(final_message.content)
```

He passes the `memory` object itself in `tools`, and `runner.until_done()` returns the final message. The runner and helper live in the SDK's beta namespace, though the memory tool needs no beta header.